To group security controls by topic, a developer at a solar panel installer splits each identifier on underscores, so `oauth_conditional_access` goes under "oauth" and `directory_sync_enabled` goes under "directory." The identifiers come from Claude's Compliance API Activity Feed.

The split should go. In an `org_security_control_attestation_updated` activity, `control` identifies the security control that the attestation (the organization's recorded value for that control on the Security posture page) applies to, and it is to be treated as an opaque string. It works as a whole key for matching and grouping, with no meaning read from its parts.

`control` is one of five string fields that this activity type adds to the standard Activity object. The other four are `action` (what changed), `status` (the attestation's value), `previous_status` (the value before the change), and `review_date` (its end date). Topic groups belong in the installer's own lookup table, keyed on the full identifier.